After a game studio moved its Claude activity collector to a new server, every call began failing with HTTP 400. The collector fills its version header from an environment variable, and the new server has last week's calendar date typed into it.

The Claude Compliance API checks the value of `anthropic-version`. When that value is empty, or is not an available API version, every endpoint returns a 400 `invalid_request_error`. Trying a different `/v1/compliance/*` path won't help, because the rejection applies to all of them. A blank value would fail in the same way as the made-up date.

The fix is to send an available version such as `2026-10-21`, shown here in cURL:

```bash
curl --fail-with-body -sS \
  "https://api.anthropic.com/v1/compliance/activities?limit=1" \
  -H "x-api-key: $ANTHROPIC_COMPLIANCE_ACCESS_KEY" \
  -H "anthropic-version: 2026-10-21"
```